Quality scores and recommended updates for CLAUDE.md files are what the example screenshot in the CLAUDE.md Management Plugin's README shows as the result of an audit. A user starts such an audit with an ordinary request, for example:

```
"check if my CLAUDE.md is up to date"
```

The phrasing "audit my CLAUDE.md files" is the other sample that the README lists. Both requests are usage examples for `claude-md-improver`, the skill in this plugin from Anthropic's `claude-plugins-official` repository.